**Q: Managed Agents question. Can I put `user_location` on `web_fetch`? And where does `max_content_tokens` belong?**

Each option was added for one tool. In the Claude Managed Agents update of August 19, 2026, `user_location` was accepted by `web_search`, and `max_content_tokens` was accepted by `web_fetch`. You set each on the matching tool's entry in the `configs` array of the `agent_toolset_20260401` toolset. Both tools' entries also took `allowed_domains` or `blocked_domains` to limit which sites they reach.

If you work in one of the typed SDKs, note that the same update turned `configs` entries into per-tool types. Requests that passed only `name`, `enabled`, and `permission_policy` on an entry continued to work.